**Q: Section 10.1.7 of the NIH/FDA protocol template in Anthropic's clinical-trial-protocol skill. What goes in it?**

Section 10.1.7, Clinical Monitoring, asks for a general description of how the conduct and progress of the clinical investigation will be monitored. The template, which ships with the skill in the anthropics/healthcare GitHub repository, lists what to cover: who will conduct the monitoring; its type, frequency, and extent; who will be provided reports of monitoring; and whether independent audits of the monitoring will be conducted. Writers may also point from Section 10.1.7 to a separate, detailed clinical monitoring plan.